**Q: Is there a way to warn users before their claude.ai login runs out? I'm using the Agent SDK in TypeScript.**

Read `credential_expires_at` on result messages. Version 0.3.318 of the Claude Agent SDK for TypeScript added this field, and it tells you when the stored claude.ai sign-in that is in use ends. Your app can check it as each result arrives and prompt the user to sign in again ahead of that time.

The field is optional, so a result message may come without it and your code should handle its absence. It describes the stored claude.ai sign-in specifically, and you need version 0.3.318 or later to receive it.